Developers who need an agent that is ready for production, and who want to specify its tools, its environments and the criteria for success themselves, can build it through a set of APIs from Anthropic. That suite of APIs is Claude Managed Agents. In Claude Academy's human-agent teams collection, it is the option for people building their own agent, while Claude Tag is the other starting point.